**Q: I assumed Claude Code resets the permission mode every time I reopen a session. Is that right?**

Not for these terminal commands. Without `-p`, each of the following restores the permission mode the session was in when Claude Code loads the conversation from its transcript, apart from certain exception cases:

```bash
claude --continue
claude --resume <session-id>
claude --resume <name>
```

The name form qualifies only when the name matches one session. To override the restored mode, pass `--permission-mode` or `--dangerously-skip-permissions`. Resuming through the session picker, through `/resume`, or with `claude -p` is governed by separate rules, so don't assume those routes behave the same way.